A student who asks "what homework do I have" or "what's due" is making the kind of request that one skill in the Studytote plugin for Claude is intended to handle. Looking across every one of the student's courses, it presents the exams, quizzes, assignments and homework due soon, along with which to begin first. Studytote's listing on claude.com names this skill whats-due.